**Q: Can I put custom UI in Claude Code? Real buttons, not just printed text.**

Yes, with a mod, which is a Claude Code plugin made of JavaScript or TypeScript event handlers. A mod can draw an interface that you interact with: a pane beside the transcript or a band above the prompt, containing tabs, buttons, and text fields.

Mods can also alter what's already on screen. Parts that Claude Code draws itself, such as a tool call's row or the spinner, can be replaced or restyled.

Both abilities come from the fact that a mod runs inside Claude Code. Settings hooks, skills, status lines, and MCP servers work from outside it, by running a script or giving Claude text or tools.